Reddit MCP Buddy, a Claude marketplace plugin that works in Claude Desktop, does more than browse and search Reddit. Its listing says it can analyze user profiles, with karma and post history, and get full post details including comments. The listing also includes helping users understand Reddit culture and terminology among the plugin's key features.